**`AskUserQuestion` tool: the `questions` input**

`AskUserQuestion` is a built-in Claude Code tool, visible in Python Agent SDK messages, that asks the user clarifying questions during execution. Its `questions` list holds 1 to 4 entries. Every entry has a `question` string with the complete question, a `header` that is shown as a chip or tag and is at most 12 characters, an `options` list of 2 to 4 choices, and a `multiSelect` boolean that permits several selections when true.

```python
{
    "questions": [
        {
            "question": "Which web framework should the server use?",
            "header": "Framework",
            "options": [
                {"label": "Flask", "description": "A minimal setup"},
                {"label": "Django", "description": "A full framework"},
            ],
            "multiSelect": False,
        }
    ]
}
```